**I'm pretty new to this. My team wants a mobile room where people can work together, and I assumed the Zoom plugin's Flutter guide only pictures audio and video for that kind of app. Is that right?**

No, the guide names three other tools for that case. The Zoom plugin, found in Anthropic's knowledge-work-plugins repository, has a Video SDK Flutter guide with a scenario called "Custom mobile collaboration room." In it, teams join named sessions through a branded Flutter UI. For the collaboration itself, the scenario has the app use chat, the command channel and share helpers. The guide lists this scenario first among its four.